**Asking for a retry from middleware in anthropic-sdk-ruby**

A contributor writing middleware for the Anthropic Ruby SDK should expect it to be invoked on each attempt, because it sits within the retry loop. The request it is handed, an `APIRequest`, cannot be mutated, and whatever status comes back is delivered as an `APIResponse`. When the middleware wants a failure to be retried, CLAUDE.md says it opts in through `Errors::RetryableError`.